**Q: I remember Asana objects having a numeric `id`. I can still pass that, or else the project's name, can't I?**

Neither is how resources are referenced. According to the asana-api skill's reference in Anthropic's claude-tag-plugins repository, Asana API resources are referenced by their string `gid`, and the legacy numeric `id` is gone. When you only know a name, resolve it to a gid through the list endpoints for workspaces, projects, users or tags before you reference the resource.

One shortcut covers your own account. Most user-valued params accept the literal `me` for the authenticated user, as in `assignee=me` or `assignee.any=me`.